`outcome_id` and `processed_at` are server-assigned fields in Claude Managed Agents (beta). They appear when a `user.define_outcome` event, which sets a rubric-graded goal for a session, is echoed back on the session's event stream. The client does not choose these values. It sends the event and reads them from the echoed copy.